Malik leads a backend team whose developers want Claude's help with queries and debugging. Today they paste table definitions and error output into the chat. Malik would let Claude connect to the tools directly, provided the company still decides who can sign in, what each person may do and what gets logged.

Enterprises build desktop extensions for this case. Desktop extensions are installable packages that run Model Context Protocol (MCP) servers, which link Claude to tools and data, locally on the user's machine for Claude Desktop. Companies use them to connect securely to development tools and databases while maintaining complete control over authentication, authorization and audit logging. Malik's team can build such an extension for its own databases and tools, and an organization owner can upload it as a custom extension for the developers.